**Finding the agent's text and the stop reason in a Managed Agents stream**

In an example raw HTTP event stream from the Claude Managed Agents beta (`managed-agents-2026-04-01`), the session starts running, the agent says something, and the session goes idle. The start is reported by `session.status_running`. The agent's words sit in content blocks inside the `content` array of `agent.message`. The reason for stopping is an object rather than a plain string: it is the `stop_reason` field of `session.status_idle`. The `data:` lines of those last two events look like this:

```
data: {"type":"agent.message","id":"sevt_...","content":[{"type":"text","text":"I'll review..."}],"processed_at":"..."}

data: {"type":"session.status_idle","id":"sevt_...","stop_reason":{"type":"end_turn"},"processed_at":"..."}
```